**Q: In a Claude Code cloud session, an MCP tool call got cut off partway. Does Claude just assume it failed?**

Claude Code 2.1.326 (November 16, 2026) improved the error for this situation. When an MCP (Model Context Protocol) tool call goes through the cloud session's proxy and is cut off after it was sent, Claude is told that the outcome is unknown. The request had already left, so neither success nor failure is established. Suppose the tool was creating a ticket: the ticket may or may not exist, and it is worth checking before repeating the call. The improvement was reported for cloud sessions, and for calls through the session's proxy that were interrupted after sending.